**Q: Am I right that I can just say "give me a CSV of my balances" and the TRES report skill kicks in, without naming it?**

Yes. The `tres-report-create` skill in the TRES Finance plugin for Claude Code is written to trigger on any report creation request. Its listed phrases include "create a report", "generate a report", "export", "run a report" and "give me a CSV/XLSX of", and it also covers any case where the user wants TRES to produce a report file.

If it is unclear which report you need, the skill tells Claude to use the `tres-report-advisor` skill first, which recommends the right TRES report, and then return to `tres-report-create` to generate it.